The Claude Agent SDK Excel Demo, Anthropic's Electron spreadsheet sample for local development, divides its project into a few parts. `agent/` contains the Python examples and the Excel agent setup, `src/main/` contains the Electron main process, and `src/renderer/` contains the React UI components. `package.json` sits at the root of `excel-demo/`.

```
excel-demo/
├── agent/
│   ├── create_workout_tracker.py
│   └── create_budget_tracker.py
├── src/
│   ├── main/
│   └── renderer/
└── package.json
```